**Subagents at the output token limit**

Subagents in Claude Code, the agents that Claude hands part of a task to, can be cut off when an answer reaches the output token limit. Claude Code 2.1.325 (November 13, 2026) improved this case. A subagent that had been cut off began to be asked for the whole answer again, more briefly. Previously it returned only the end of its answer.